Ingrid keeps the configuration of every tool her engineering group uses in version control. One organization-level group of Anthropic settings is still tracked in a screenshot, and she wants her sync script to read it and write changes back.

The group in her screenshot is the organization's compliance settings, which the Anthropic Python SDK handles through `client.organization.compliance_settings`. Reading them needs no ID or other argument: `retrieve()` sends GET /v1/organizations/compliance_settings. Changing them uses `update(**params)`, which sends a POST to the same path. Both methods return `OrganizationComplianceSettings`, so Ingrid's script works with one type before and after a change. These two methods are the whole resource.

```python
# client is the SDK client; params holds the request's parameters
before = client.organization.compliance_settings.retrieve()
after = client.organization.compliance_settings.update(**params)
```